**`claude_agent_sdk` and MCP servers**

The `claude_agent_sdk` Python package, called the Claude Code SDK in the Claude Cookbook's Observability Agent notebook (September 12, 2025), connects agents to external systems through Model Context Protocol (MCP) servers. MCP is an open-source standard for AI-tool integrations. The notebook begins with the Git MCP server for local Git operations and then moves to the GitHub MCP server for full GitHub platform integration. Server definitions are passed in the `mcp_servers` option of `ClaudeAgentOptions`. This one defines the Git server, where `git_repo_root` holds the path of a valid Git repository's root:

```python
git_mcp = {
    "git": {
        "command": "uv",
        "args": ["run", "python", "-m", "mcp_server_git", "--repository", git_repo_root],
    }
}
```